**Stopping a hostile webpage from pulling files off your machine**

A hostile page can try to get Claude to send it whatever files your browser automation is able to read. The defense has two parts. First, set aside an allowlisted directory used only for uploads and containing nothing but the task's files. Second, fully resolve every requested path, including `..` segments and symlinks, and reject any result that lands elsewhere. Both are preconditions for enabling `file_upload` in `browser_toolset_20260801`, the Claude API's browser use tool, since its paths are composed while untrusted content is being read.